Turning the effort setting up and down made no visible difference to how deeply a wine-pairing assistant reasoned about a seven-course menu. Its developer suspected a bug. The requests go to the Claude API with `thinking.type` set to `enabled`.

That setting is extended thinking, a deprecated mode for earlier Claude models, and in this mode the depth of thinking comes from `budget_tokens`, the fixed thinking budget. So the value to change is the budget:

```json
{
  "max_tokens": 12000,
  "thinking": {"type": "enabled", "budget_tokens": 9000}
}
```

Claude Opus 4.5 (`claude-opus-4-5-20251101`) adds a nuance: on that model, effort shapes the whole response and works together with the budget. One caution applies to any budget change. The value is part of the cached prompt, so altering it partway through a conversation makes cached messages miss.